Top-level user intent categories, the broad labels for what a customer wants, can look like this example set for ticket routing with Claude:

1. Technical issue
2. Account management
3. Product information
4. User guidance
5. Feedback
6. Order-related
7. Service request
8. Security concerns
9. Compliance and legal
10. Emergency support
11. Training and education
12. Integration and API

These twelve are examples of how a team can sort customer support tickets by intent.